A game studio keeps its coding conventions in `AGENTS.md` files at several levels of its repository, and one of them pulls in a style guide through an `@` import. Hana, the lead, asks how these reach Claude Code without anything appearing twice.

The built-in agents-md mod handles this in its hook on `prompt.context`, the event that hands a plugin the list of instruction files. When the `instructionFiles` option is `claude-md-or-agents-md` (the default) or `claude-md-and-agents-md`, the hook walks `$.fs.ancestors` for the `AGENTS.md` files above the working directory and answers them as instruction files of kind `project`. Each `@` import becomes its own entry, placed after the file that imports it. Files the engine already holds, matched by path or by content, are left out. Under the default mode, this happens only when the project has no `CLAUDE.md` of its own.